**Web search, web fetch and tool search compared for caching**

Web search, web fetch and tool search differ in their effect on the Claude API prompt cache. Web search and web fetch each invalidate the system and messages caches when enabled or disabled. Tool search behaves differently: the deferred tools it discovers are loaded as `tool_reference` blocks in the conversation history, which preserves the prefix cache.